# Scenario: tracing what leaks from a hosted browser session

Consider an agent written with the Claude SDK browser toolset (beta, available for Python and TypeScript) that compares product listings. Its driver connects to a browser at a hosted provider. Following the data through one session shows four places that need attention.

**Connecting.** The driver authenticates with the provider's API key and opens the session's connection URL. That URL can itself contain a key. A failed connection whose error message repeats the URL would expose it, so neither value belongs in logs, tool results, or error text.

**Browsing.** The developer's firewall rules have no effect here, because egress and host isolation for a hosted browser are the provider's to control. The one check left on the browser's requests is the driver's request hook. Before launch, the developer finds out what the browser's network can reach.

**Reading.** A listing page returns text, and the driver also passes along screenshots, console and network entries, tab titles, and download names. All of these come from the page and are untrusted, including the short ones such as a tab title.

**Running script.** Suppose the developer enables `javascript_exec`, a member that is off by default. Its scripts carry the page's own authority, which covers cookies, storage, and signed-in sessions. The browser profile therefore must not be signed in to an account whose data or actions the developer wouldn't hand to Claude.

**Afterward.** If this provider records sessions, a second copy of everything Claude saw and typed now exists. The provider's retention terms govern that recording.